**Q: I ran `/feedback` in Claude Code while using Amazon Bedrock. Did Anthropic receive my report?**

Not yet. When you use a third-party provider such as Amazon Bedrock or Google Cloud's Agent Platform, or have no Anthropic credentials configured, `/feedback` writes the report to a local archive instead of sending it. Look for it under:

```
~/.claude/feedback-bundles/
```

Known API key and token patterns are redacted before the archive is written. Nothing leaves your machine until you deliver the file yourself, either by sending it to your Anthropic account representative or by attaching it to a support request.